**Troubleshooting: did the scheduled reviewer remember its last run?**

*Applies to:* the Claude Cookbook scheduled repository reviewer, built in Python on the Claude Agent SDK.

*Symptom.* A follow-up review reads like a first look at the repository, and you suspect that the agent started over.

*Background.* The reviewer has no separate store of past findings. Its memory is the resumed session, requested with `ClaudeAgentOptions(resume=...)`, which brings the entire prior pass along: the reported findings and everything the agent read. Starting fresh is a valid design for some jobs, but in this reviewer every run after the first is meant to resume.

*Check the continuity fields.* The follow-up schema is the first-review schema merged with three extra required fields:

- `previous_review_id`, pointing back at the earlier review
- `previous_finding_ids`, the ids of that review's findings
- `resolved`, the earlier finding ids that no longer apply

The first two are the continuity assertion. On a second run that carried the first review forward, they come back holding the first run's review id and finding ids. If the reviewer started over, those fields say so, and that run's log line is where you find out.

*Check for a failed run.* On cron, the reviewer runs through the companion script `scheduled_review.py`. It prints greppable `VERDICT` and completion lines, so search the log for both. A failure takes a narrow `except ResultError` path and exits non-zero, which makes the exit status worth checking as well.

*Next step.* If the run completed but the fields do not match the earlier review, confirm that the run's options set `resume` to the previous run's session.